**Ruby error class names and their Claude API statuses**

`InternalServerError` rescues every 5xx from the Claude API in the Ruby SDK, including 500, 504 and 529. Two of those statuses also have narrower classes: `GatewayTimeoutError` for 504 and `OverloadedError` for 529. The remaining status classes in `Anthropic::Errors` are `BadRequestError` (400), `AuthenticationError` (401), `PermissionDeniedError` (403), `NotFoundError` (404), `ConflictError` (409), `ContentTooLargeError` (413), `UnprocessableEntityError` (422) and `RateLimitError` (429). Error codes, which name one specific cause, have classes as well, such as `Anthropic::EnforcedSpendLimitReachedError`, defined outside that module.

```ruby
begin
  # Claude API call
rescue Anthropic::Errors::OverloadedError
  # 529
rescue Anthropic::Errors::InternalServerError
  # other 5xx
end
```